**Architecture decision record: one Claude API workspace per product**

*Status:* accepted (illustrative).

*Context.* Three products, a search assistant, a ticket summarizer and a nightly tagging job, call the Claude API through one shared API key. The summarizer team wants to lower its costs. The savings levers that pay depend on how a workload is shaped, so the team first needs a profile of where its own tokens go, either measured or estimated.

The measuring tool is the Usage and Cost Analytics API, whose reports describe the whole organization. Its filters `api_key_ids[]` and `workspace_ids[]` limit a read to chosen keys or workspaces, but they can only follow a separation that already exists. Filtering on the shared key returns all three products blended together.

*Decision.* Each product receives its own key or workspace before any per-project measurement is attempted.

*Consequences.*

1. The summarizer's reads become attributable. This includes the read taken after a cost change goes live to confirm that it saved money. That confirmation is a per-project read, and on a shared key it cannot be credited to the change.
2. Optimization effort is sized by the summarizer's spend. The organization's blended total does not decide how much work the summarizer deserves.
3. Every report still gets a plausibility test before anyone quotes it as one product's spend. The models listed should be the ones the code calls, and the volume should be of a believable order of magnitude. A mismatch is reconciled against an estimate made from the code.

*Limit of this decision.* A Claude Enterprise organization can't split these reports by API key or workspace, so per-key and per-workspace reads don't apply there.